An architecture firm's IT lead is puzzled. A colleague connected a service's credential in claude.ai, Claude in Slack got a new extension, and the next run of the firm's config-from-Git job deleted it.

The job calls Update Bundle Plugins in the Claude Tag API (beta, Claude Enterprise only), which removes any plugin missing from the `plugin_ids` list it receives. The Bundle, meaning the configuration attached to Slack channels or workspaces, can change between API requests. For some services, claude.ai adds Anthropic's plugin when a person connects a credential. People can also edit the plugin list in claude.ai, and read-only mode doesn't stop them.

The fix is read, merge, write: fetch the list with Get Bundle Plugins, add to the Git copy whatever appeared since the last request, then send the merged list. Doing so matters because removed plugins can't always be added back.